**A bypass warning that appears in one Claude Code entry point but not another**

Interactive Claude Code sessions may start in `bypassPermissions` mode without the warning dialog while another command still displays it. The mismatch can come from where the acceptance is stored. For interactive sessions, `skipDangerousModePermissionPrompt` in `.claude/settings.local.json` or a `--settings` file is enough. The command that disregards those two sources is `claude agents`. To resolve the difference, accept the warning when it appears: Claude Code then adds the key to `~/.claude/settings.json`, which is the file `claude agents` checks.